# Decision guide: credentials for Claude Desktop on 3P with Bedrock Mantle

Use these questions when Claude Desktop on 3P (third-party inference) will call Claude models on AWS and you are considering the Amazon Bedrock Mantle provider.

**1. Does each user need to authenticate through IAM Identity Center?**

If so, Mantle is the wrong provider, and the standard Amazon Bedrock provider is the one to choose. Mantle accepts a bearer token and nothing else: it offers neither in-app AWS sign-in nor named-profile support. If not, continue.

**2. Can the token be stored statically in the managed configuration?**

- **Yes.** Set `inferenceBedrockBearerToken` to a long-lived token and distribute it in the managed profile. This approach suits any Mantle deployment and calls for no preparation on individual devices.
- **No.** Use a credential helper, set through `inferenceCredentialHelper`. A credential helper is an executable that prints the bearer token to stdout at runtime.

**3. Where does the token come from?**

The Mantle bearer token is an Amazon Bedrock API key. First enable Claude models in the AWS account, leaving out the IAM Identity Center steps. Then generate a key under **API keys** in that account's Amazon Bedrock console, where the key can be long-term or short-term.

| Need | Choice |
| - | - |
| Per-user IAM Identity Center sign-in | Standard Amazon Bedrock provider |
| No per-device preparation | Mantle with `inferenceBedrockBearerToken` |
| Token not stored statically | Mantle with `inferenceCredentialHelper` |